**Recovering the reasoning as well as the numbers**

After an interruption, saved scores show how each round of hill-climbing a Claude-powered app turned out, but they do not restore the session that chose the changes. This gap matters when the proposer/analyzer is a separate, long-lived session. To rebuild it, the loop needs the traces and scores that session received and the rationale it gave for each change. The place to keep all of that material is the flow directory.